Fixing a typo in turn two of a long Claude API conversation looks harmless, but turn two has already been sent. Any edit to previously sent content can restart the prompt cache, the stored prefix that lets later calls avoid reprocessing and start responding sooner. The way to avoid this is to leave past turns exactly as they were and add anything new after them, a practice known as keeping history append-only.